# How to set up the Salesforce in Claude plugin

Salesforce in Claude is a Claude plugin aimed at sales work. Setting it up involves two roles, an admin and the individual user, and the admin's part comes first.

**Before starting: check the plan.** According to the claude.com changelog, Salesforce in Claude is generally available on Team and Enterprise plans. Confirm that your organization uses one of these two Claude plans.

**Step 1 (admin): connect Salesforce.** Your admin connects Salesforce for the organization. The two user steps below follow this connection.

**Step 2 (you): add the plugin.** In Claude, go to Customize > Plugins and add the plugin from there.

**Step 3 (you): sign in.** Use your own Salesforce account to sign in. The admin's connection is made for the organization, and the sign-in is a separate step that each person completes individually.

| Step | Who does it | Action |
|---|---|---|
| 1 | Admin | Connects Salesforce for the organization |
| 2 | User | Adds the plugin from Customize > Plugins |
| 3 | User | Signs in with their own Salesforce account |

**After setup: permissions.** The changelog states, "The plugin works within your existing Salesforce permissions." The permissions already attached to the Salesforce account that you signed in with are therefore the ones that apply when you use the plugin from Claude.